Prompt caching makes contextual embeddings (chunks embedded together with a Claude-written description of their place in the document) cheaper to produce, as the Claude Cookbook guide of September 13, 2024 demonstrates. Each full document is written to the cache a single time and is then read again for every chunk taken from it. The hit rate therefore depends on chunks per document, and files split into many chunks gain the most. Handling documents sequentially instead of randomly shuffling chunks is crucial for cache efficiency.